An executive assistant learns best by watching something built in front of her. Before trying to have Claude handle repeating chores on a timetable, she would like to see examples close to her own day of summaries, email and morning preparation.

Anthropic's webinar with its partner Andela, "Scheduled tasks: hand Claude the work you repeat every week," was scheduled for Dec 22, 2026, and includes live demos meant to show what scheduled tasks look like on real work. Three are listed. The first is a weekly digest. The second is an inbox watch that flags urgent requests. The third is a morning brief that learns from the user's replies. Anthropic notes that all demo data is fictional, so the emails and updates on screen are made-up examples. Live Q&A follows the 60-minute session.